**Questions and answers: people and legacy code in Anthropic's Code Modernization Playbook**

*Why does the playbook say legacy roles are hard to staff?*
Anthropic's Code Modernization Playbook points to two pressures. Proficiency in older languages and architectures is becoming scarce among technical professionals. Meanwhile, young developers leaving computer science programs were trained on modern languages and cloud-native architectures, which makes positions requiring old languages increasingly difficult to fill.

*What happens to the engineers who already maintain these systems?*
The guide says their maintenance load traps them in a vicious cycle of fighting fires instead of shipping features. Motivation drains away on outdated systems and burnout speeds up. Across entire teams, "that's just how things work here" becomes the standard reply to systemic inefficiencies.

*Where did the knowledge of these systems go?*
Staff turnover and organizational changes often cause documentation to disappear over time, according to the playbook. The people who designed and implemented the systems have often moved on and taken their contextual knowledge with them. Critical business logic ends up locked in code that few people understand and even fewer can modify safely.

*Why don't teams just change the code?*
A culture of fear develops around touching systems labeled "working." The playbook says that label often means "we're afraid to verify if it actually works correctly." Teams recognize that change is necessary but fear its potential consequences, and this risk-averse paralysis preserves a status quo that grows increasingly untenable.